Attendees of a weekly book club complain that their laptops strain and the picture freezes as more people join. Arjun, who built the site on the Zoom Video SDK for Web, gave every participant tile its own renderer.

The Zoom plugin's rendering best practices address this case; the plugin says they show up repeatedly in forum threads about "high CPU", "freezing" and "Safari/Firefox rendering". Three of them apply to Arjun's design.

First, prefer a single rendering pipeline or control over one independent renderer per participant, which is the opposite of what he built. Second, add videos incrementally and measure CPU/GPU usage along the way. Third, consider lower-quality subscriptions for non-active speakers, meaning the app would receive the video of members who are only listening at a lower quality than that of the person talking.